**`CLAUDE_CODE_FORK_SUBAGENT`**

`CLAUDE_CODE_FORK_SUBAGENT`, set to `0`, turns fork subagents off in sessions of the TypeScript Claude Agent SDK. Fork subagents are the subagents started with `subagent_type: "fork"`. The switch mattered to SDK hosts from version 0.3.302, which made fork subagents on by default in SDK sessions, matching the terminal. That release continued to offer `run_in_background`.

```bash
CLAUDE_CODE_FORK_SUBAGENT=0
```